To learn why an OpenTelemetry destination has trouble receiving Claude API spans, start in the Claude Console. If the most recent delivery didn't succeed, you can read its error by hovering over the **Failing** state. If the destination is switched off, hovering over **Disabled** explains the cause. Both states appear in the destination's **Delivery** column.